**Is it safe to insert every row from an incremental chat export as new?**

*I resume from a saved cursor each time, so I figured nothing could repeat.*

Repeats do happen. In a Compliance API export ordered by `updated_at`, a claude.ai chat you already stored lands ahead of your saved cursor again in three situations: it gets a new message, it is moved into or out of a project, or it is deleted in claude.ai. Each run therefore mixes brand-new chats with older ones. Process results idempotently, meaning that handling the same chat twice is harmless, and use the chat `id` as the key.

The reverse is worth knowing too. Other edits, a rename for example, are not guaranteed to bring a chat back, so a stored `name` can lag behind.